# Runbook review: finishing a self-supplied CA replacement on Helm

A teammate drafted the closing steps for a Claude Enterprise MCP tunnel whose certificate authority (CA) and key the team supplied through the Helm value `certificates.caSecret`. The procedure for this case is "Replace your own CA". The draft reads:

```text
1. Rollout finished in the first cluster.
2. Ask an Owner to revoke the old CA.
3. Test the tunnel with a tool call.
4. Delete every Secret except the new CA's Secret.
```

**Lines 1 and 2: revocation comes too early.** One cluster finishing is not enough. As soon as a CA is revoked, any install still using it fails its requests, and only an Owner adding the CA again or a replacement ends that.

**Lines 2 and 3: swap them.** Run the tool-call test when each install serves the new certificate. The request to the Owner follows a passing test. It should also say which CA to revoke: the one listed under **Certificates** with the old fingerprint recorded at the start.

**Line 4: deletes too much.** The final Helm step removes two kinds of Secret in each cluster: the old CA's Secret, whose name was recorded from `certificates.caSecret` before that value changed, and any unused new Secret left over from a repeated step. Two Secrets stay: `mcp-tunnel` and whichever one `certificates.caSecret` names.

The corrected ending:

```text
1. Every install serves the new certificate.
2. Test the tunnel with a tool call.
3. On a pass, an Owner revokes the CA with the old fingerprint.
4. In each cluster, delete the old CA's Secret and unused new Secrets.
   Keep mcp-tunnel and the Secret named by certificates.caSecret.
```